Dana works the support desk for an online language school and keeps receiving "I can't get into my lesson" tickets. She wants to map each error message to a cause so she can tell the engineers what to fix.

The partner-built Zoom plugin's reference for the Zoom Video SDK for Web lists three common join errors. `Invalid signature` means the JWT, the signature passed when joining, has expired or is malformed, and the fix is to generate a new signature. `Session does not exist` means the host hasn't started yet, so the app should show a "waiting" message and retry. `Permission denied` means the user denied camera or microphone access, and the app should request permission again.

By that list, a student who sees `Session does not exist` has arrived before the host started the lesson.